AWS customers saw two Claude announcements within a month in 2026. Those working from the Amazon Bedrock console could, as of April 16, call the Messages API at `/anthropic/v1/messages`, an option open to all Bedrock customers and named Claude in Amazon Bedrock. Those wanting the Claude API on infrastructure that Anthropic manages, while being billed by AWS and authenticating with IAM, were served by the May 11 launch of Claude Platform on AWS.